**Q: Simple classifier, no reasoning wanted. `thinking: {"type": "disabled"}` should do it on Claude Fable 5.2, yes?**

It won't: the Messages API answers that setting with a 400 error on Claude Fable 5.2. Adaptive thinking is always on for this model and has no off switch. A fixed token budget is rejected as well, so `thinking: {"type": "enabled"}` with `budget_tokens` also returns a 400 error.

Two forms are valid. Either drop the `thinking` field from the request entirely, or send:

```json
"thinking": {"type": "adaptive"}
```

What you can control is depth, through the effort parameter. Claude Fable 5.2 defaults to `high`, and `low` and `medium` sit below it. For easy requests that run too slowly or cost too much, pick a lower effort level.